Because a DMCA counter-notice carries an admission of federal court jurisdiction, sign-off on one generally goes higher than the person who approves an ordinary DMCA takedown. Anthropic's ip-legal takedown skill (claude-for-legal repository) says so in the gate it shows before a counter-notice is delivered. That gate names the specific approver by reading the practice profile, the plugin's record of the user's enforcement posture, under Enforcement posture → Approval matrix.